**Q: Besides the records themselves, can Claude's Zoho CRM connector do anything with notes or with the CRM's users?**

It has tools for both. For notes, the Zoho CRM MCP (Model Context Protocol) server in the Claude marketplace lists `Create_Notes`, `Update_Notes` and `Delete_Notes`, all three with plural names. For users it lists four tools: `Get_Users`, `Get_User`, `Update_Users` and `Update_User`, which gives a plural and a singular version of both getting and updating. The two groups differ in the operations that they name. The note tools are for creating, updating and deleting, and the user tools are for getting and updating, with no create or delete tool for users in the listing.